**Q: Some of our users are in China. My understanding is that Zoom's web SDK has a separate CDN for them, and that I need to set it before preloading WebAssembly. Is that correct?**

Correct on both counts. For users in China, the Zoom Meeting SDK for Web should use the China-specific CDN at `jssdk.zoomus.cn`. You select it with `ZoomMtg.setZoomJSLib()`, and that call must come before `ZoomMtg.preLoadWasm()`, the method that preloads WebAssembly for faster init. The Zoom plugin's web reference in Anthropic's knowledge-work-plugins repository gives the URL with a `{VERSION}` placeholder and `'/av'` as the second argument:

```javascript
// Set before preLoadWasm()
ZoomMtg.setZoomJSLib('https://jssdk.zoomus.cn/{VERSION}/lib', '/av');

ZoomMtg.preLoadWasm();
```